`/firetiger:query` lets a user of the Firetiger plugin for Claude Code query telemetry with SQL. Three kinds of data are within its reach: traces, logs and metrics. Firetiger's marketplace listing illustrates the command with the request "show me the slowest API calls in the last hour."

```
/firetiger:query
```